**Q: After restoring self-hosted Claude Managed Agents, can't I trust the agent list to tell me who should be paused?**

Not fully, because the restored list lacks any pause made after the backup. What you do as administrator depends on whether you read the list before the restore.

If you did, pause each agent that you noted. If you couldn't, read `GET /v1/agents?include_archived=true` now, note agents whose `status.type` is `pausing` or `paused`, and then pause every agent, archived ones included. Later, unpause an agent that you didn't note only when you are sure it wasn't paused before the restore.

Either way, pausing isn't the end. Repeat each forced stop, and redo the other changes made since the backup, such as revoking keys.